**Strict response checking for a single Claude call in C#, leaving the rest as they are. Possible?**

It is. The Anthropic C# SDK has a `ResponseValidation` option that checks upfront that a Claude API response is well-typed, and `WithOptions` limits it to one method call:

```csharp
var message = await client
    .WithOptions(options =>
        options with { ResponseValidation = true }
    )
    .Messages.Create(parameters);
```

`parameters` stands for your `MessageCreateParams`, and the original `client` isn't affected. Should you later want the check everywhere, set it on the client itself:

```csharp
using Anthropic;

AnthropicClient client = new() { ResponseValidation = true };
```

Without upfront validation, a rare response of the wrong type causes no exception until you directly access the property, which then throws `AnthropicInvalidDataException`.